One JSON file in the freeform breakout of Anthropic's Agent SDK workshop is generated automatically at runtime rather than supplied by the participant. Its name is `memory_store.json`. Files like `calendar.json` or `tickets.json` have to be added by the participant to feed their tool categories, but this one needs no preparation, since the `memory` tool category creates it.